Drafting launch notes for an aquarium-supply shop's overnight restocking assistant, a developer writes that its hosted agent service is "fully released on the big clouds, experimental only when called directly." His business partner asks him to confirm that line before it goes out.

The line is wrong. The service is Claude Managed Agents, Anthropic's pre-built agent harness that runs in managed infrastructure, and its status is beta wherever it is offered: the Claude API, Amazon Bedrock, Claude Platform on AWS, and Claude Models on Google Cloud (Anthropic managed). The status is also the same for all models, so no pairing of model and platform is outside the beta.

The corrected note should say "beta on all four platforms, for every model." It can add that some features and session behavior on the three cloud platforms differ from the Claude API.